Tiller is a plugin listed in the Claude marketplace. Its listing describes it in one line: "Connect to your transactions in your Tiller spreadsheet". Once the plugin is added, Claude can access the transactions held in that spreadsheet, and the user can ask Claude questions about their spending. The listing offers an "Add to Claude" link for setting up the connection.